A release checklist for an esports coaching assistant includes the line "confirm that agents can no longer launch multi-agent scripts." The developer who edited the server settings needs a direct test to tick it off.

The setting concerns dynamic workflows, the beta feature of self-hosted Claude Managed Agents in which an agent writes a script that starts many agents. After setting `enabled: false` under `workflows:` in the settings file and applying the change, he tries to create an agent with this multiagent configuration:

```json
{ "type": "multiagent_20261001", "workflows": { "type": "enabled" } }
```

With the feature off, the server returns a `400` error that includes `this server runs no workflows`. That error is the result he is looking for. Runs that were already open still continue until they finish or are ended.